**Stopping an agent that went down the wrong path**

Priorities shift while a Claude Managed Agents (beta) agent is mid-task, and you want it on something else now. One Python call can carry both the stop signal and the replacement instruction:

```python
new_direction = {
    "type": "user.message",
    "content": [{"type": "text", "text": "Instead, write tests for utils.py."}],
}
client.beta.sessions.events.send(
    session.id,
    events=[{"type": "user.interrupt"}, new_direction],
)
```

Control comes back to your code at queueing time, without waiting for the stop to be applied. The stop signal, which goes ahead of the `user.message`, is the `user.interrupt` event.